**Where data goes after the Claude Desktop migration to Claude Enterprise**

Migrated sessions stay on the computer and don't sync to claude.ai after Claude Desktop moves from a cloud provider to Claude Enterprise. Continuing one of them, however, sends its content to Anthropic. Several other items go to the user's account: uploaded skills, added instructions, added memory, plugin marketplaces, and the tool on/off switches of local MCP servers other than desktop extensions. Claude also sends standard usage data.